# How to move an in-process MCP server to mcp 2.x with the Claude Agent SDK for Python

An in-process SDK MCP server is an MCP server that runs inside your own Python application. The `mcp` package underpins it.

1. **Upgrade the SDK to 0.2.140 or later.** That release added support for `mcp` 2.x next to 1.x and widened the dependency range to the following:

   ```
   mcp>=1.23.0,<3.0.0
   ```

   Either major version is acceptable inside that range.

2. **Choose 2.x if interrupts should cancel tools.** Cancellation of a tool on interrupt is supported on mcp 2.x.

3. **Leave annotation spellings alone.** `claude_agent_sdk.ToolAnnotations` takes hint names in camelCase and in snake_case, whichever mcp version is installed.

4. **Keep any hand-built server.** Version 0.2.140 switched in-process servers from hand-rolled JSON-RPC dispatch to the in-memory transport that mcp itself provides. A `mcp.server.Server` instance you assembled yourself works at full fidelity as a result: its resources, its prompts and every result content type get to the CLI verbatim.

5. **Read the server list from the init message.** On 0.2.166 or later, the payload of the init system message is typed by the `SystemInitData` TypedDict. With that message in `msg`:

   ```python
   init = cast(SystemInitData, msg.data)
   servers = init["mcp_servers"]
   ```

   The same cast exposes other typed fields, among them `capabilities` and `model`. Version 0.2.166 shipped `SystemInitMcpServer`, `SystemInitPlugin` and `SystemInitPluginError` as nested types, together with the `FastModeState` and `FastModeDisabledReason` literals.